**Get Chat Project Usage and Get Project Usage need a child organization's key**

Get Chat Project Usage and Get Project Usage are the calls to use for project names when working with Claude Platform's Usage and Cost Analytics API. A parent organization's key, which reports across child organizations, can't call either one. To get the names, make these calls with each child organization's Analytics API key. This rule accompanies reports by project and project tag, a beta feature with the header `analytics-usage-cost-2026-08-24`.